**My personal Claude account was claimed by my employer's Enterprise organization. If I pick "Bring what you can," does everything come along automatically?**

No. That option moves your existing personal-account data into the organization's Claude Enterprise workspace, but some things stay behind, most importantly custom skills, Claude Docs, Cowork tasks in the cloud, and your connected apps. Save whatever won't move first, because the personal account closes and is deleted afterward. Before you confirm, Claude shows a list of what will and won't move from your account.

You also need a seat in the organization to bring your data, so ask your admin for one. The option isn't available if your organization has turned on HIPAA readiness or customer-managed encryption keys (CMEK).